**`updatedInput` in a Claude Code PermissionRequest hook**

`updatedInput` is a field of the `decision` object that a Claude Code `PermissionRequest` hook returns when answering a tool permission request for the user. It works only with `behavior: "allow"`, and it changes the tool's input parameters before the tool executes. The value replaces the entire input object, so fields that stay the same must be included next to the modified ones. Claude Code then re-evaluates the modified input against deny and ask rules.